**Q: Our Claude Desktop config endpoint validates the token and then looks the person up by email. That covers security, doesn't it?**

The lookup needs changing. You're right that a bootstrap server must do more than validate: a valid token proves who is calling, not that they're entitled to a configuration. So check the caller's identity claim against your directory before responding, and return `403` when the token is valid but the caller isn't entitled.

Email is the weak part. Don't authorize on `email` or `preferred_username` alone, because both claims are mutable and may be missing for guest or external-identity users. Use a stable per-user claim, such as `oid` in Microsoft Entra ID or `sub` in generic OIDC.